# Comparison: what the Docusign plugin's listing says and which tools it names

The Claude marketplace listing for the Docusign plugin has a short description and a list of tools. The description says the plugin simplifies contract management through intelligent automation powered by Docusign, and that it reaches past simple execution to make complex agreement workflows effortless. Two subjects in that description, agreements and workflows, also appear in tool names. The table pairs them by shared wording. The listing itself does not assign tools to claims.

| | Agreements | Workflows |
|---|---|---|
| What the listing says users can do in natural language | Connect with their agreement data and instantly surface insights such as renewal dates and key obligations | Create automated workflows |
| Number of tools in the group | Four | Four |
| Tool names | `getAllAgreements`, `getAgreementDetails`, `getAgreementFilterSkill`, `getEnvelopeVsAgreementSkill` | `getWorkflowsList`, `getWorkflowTriggerRequirements`, `triggerWorkflow`, `getWorkflowInstancesList` |
| Opening verbs | "get" in all four | "get" in three, "trigger" in one |

The two groups are equal in size but differ in their naming. Half of the agreement tools carry the suffix "Skill", namely `getAgreementFilterSkill` and `getEnvelopeVsAgreementSkill`, while no workflow tool does. Among the workflow tools, the word "trigger" occurs twice, once in `getWorkflowTriggerRequirements` and once in `triggerWorkflow`. Renewal dates and key obligations are mentioned in the listing's description as examples of insights, and no tool name refers to either one.